`NoBillingWorkspaceRole` is the type of the `workspace_role` body parameter in the Claude API's Create Service Account Workspace Member endpoint (`POST /v1/organizations/workspaces/{workspace_id}/service_accounts`). The parameter sets the role that a service account receives when it is added to a workspace, and it accepts one of four values:

- `"workspace_admin"`
- `"workspace_developer"`
- `"workspace_restricted_developer"`
- `"workspace_user"`